**Q: Leadership wants a monthly slide on how much people use Claude Enterprise and what it costs. I've never touched these APIs. What access do I request?**

Ask the primary owner for an Enterprise Admin API key with the `read:analytics` scope. Organization owners can't select it, so the request has to go to that person.

This one scope opens two reporting APIs. The Claude Enterprise Analytics API supplies engagement, adoption, cost, and usage reports, which suits the question of how much people use Claude. The Usage and Cost Analytics API supplies token usage and cost reports. Per-member spend limits aren't included; those need `read:spend_limits`, which the same key can hold.